**Is there a way to notice when someone or something modifies settings or skills while Claude Code is running?**

Yes, through the `ConfigChange` hook event. Hooks are shell commands that Claude Code runs at defined points, and this event lets you track changes to settings files or skills files during a session. The hook's `matcher` narrows it by the type of configuration involved. The values are:

- `user_settings`
- `project_settings`
- `local_settings`
- `policy_settings`
- `skills`

A matcher of `skills`, for example, limits the hook to changes in skills files. Be aware that certain changes skip the `ConfigChange` hook, so it isn't a record of every possible modification.